**Availability and entitlement: two questions behind end-customer ZDR**

Some vendors that build on Claude Platform have been told by Anthropic that their customers, called end customers, apply to Anthropic directly for zero data retention (ZDR) on Covered Models. Such a vendor sends each end customer an enrollment link, waits for Anthropic's review, which can take several weeks, and moves that customer's traffic only after approval. The arrangement is easier to follow as two separate questions.

The first question is whether ZDR is available on a model. The vendor's Legacy ZDR arrangement is what provides ZDR, and the Platform Zero Data Retention terms extend it to the Covered Models that those terms cover.

The second question is who may use it. Anthropic's approval answers that one, customer by customer.

The vendor's routing keeps the two answers aligned. Once the terms are accepted, ZDR access to the covered models is on in every workspace that lacks 30-day retention, and the Default Workspace is one of them if it lacks that retention. An end customer without approval whose requests arrive in such a workspace would get ZDR.

For that reason, the first step is to create and test a pair of workspaces. One has ZDR and is reserved for "eligible" end customers, which on this path means customers that Anthropic approved. The other has 30-day retention and takes everyone else. While an application is pending, every request from that customer to a model under the terms goes through the 30-day workspace.

The separation has to be finished before the terms are accepted. The single exception is a vendor that uses only a model for which Anthropic has given it a later date.